Aiko is preparing her company's Google Cloud project for a move from Claude Enterprise to Claude Desktop on a cloud provider. Her red team works with verified cyber access, uses two models, and runs them in two locations. She has linked the project in the Verification Portal and wants to know what remains on Google's side.

For the Cyber Verification Program (CVP) on Google Cloud's Agent Platform, two steps follow in order. First, the organization accepts the Advanced AI Safety Addendum. Then it enables advanced AI capabilities and data sharing for each model and location it uses. Because the second step applies per model and per location, Aiko can't enable it once and consider it done; she has to cover both models in both locations. Google's enrollment steps describe the procedure in detail.